At a publishing house, the workspace administrator is phasing out a calendar integration that the company turned on for Claude last year. She made the API call meant to shut the door on it and got a `200`, but the integration is still enabled and nothing seems to have changed.

She used the Set Connector Request Block endpoint (`POST /v1/organizations/connector_request_blocks/{directory_connector_id}`), which records a Connector Request Block: an object that stops members from asking for one directory connector. When the organization has that connector enabled, the block takes effect only once the connector is removed. Her remaining step is therefore to remove the connector, and from then on members cannot ask for it.

This endpoint is part of the Connectors API, which is in beta and open to Claude Enterprise organizations only, apart from those with HIPAA readiness enabled.